**Q:** I was about to pass the path to my Google service account file plus a JSON array of scopes to the Claude Tag API. Is that the right shape?

**A:** Both need changing. In a `gcp_service_account_key` credential, `key` holds the text of the Google Cloud service account's JSON key file as a string, not a file path. And `scope` holds one or more OAuth scopes separated by spaces, not an array. Both are required, and `key` is secret. In Python:

```python
from pathlib import Path

auth = {
    "type": "gcp_service_account_key",
    "key": Path("service-account-key.json").read_text(),
    "scope": "https://www.googleapis.com/auth/devstorage.read_only",
}
```

The Claude Tag API is in beta and limited to Claude Enterprise organizations.